**Does it matter whether we're the vendor or the customer when the commercial-legal plugin interviews me about our playbook?**

It changes the wording of every question. In Part 1 of the cold-start interview, the setup conversation of the commercial-legal plugin in Anthropic's claude-for-legal repository, you choose sales-side (you are the vendor), purchasing-side (you are the customer) or both. The skill then tells Claude to frame each Part 2 playbook question in the voice of the side being built. Sales-side questions concern the position the company offers on its own paper, such as "what cap do we offer". Purchasing-side questions concern what it accepts from counterparties, such as "what cap do we accept from vendors". The instruction on combining them is "Never mix."